**Decision Guide: Which Claude Model Should Power a Support Chatbot?**

Three things pull against each other when you pick a model for a customer support agent on the Claude API: cost, accuracy and response time. Work through the following questions in order.

**Are you starting fresh?** Begin with Claude Opus 5.6. It balances all three concerns, so it is the recommended starting point.

**Do your customers bring hard problems?** Claude Opus 5.6 remains the fit. It suits even the most complex support scenarios, those that call for deep reasoning over long conversations with many steps.

**Are replies too slow?** Change the effort level before you change the model. Effort is a setting that you can lower to get faster replies.

**Are replies still too slow?** Retrieval-augmented generation (RAG, where retrieved information is placed in Claude's context), tool use and long prompts can keep response times high even after effort comes down. In that case, try Claude Haiku 5.5.

**Which effort level goes with Claude Haiku 5.5?** The model is fastest at `low`, which suits chat and short tool tasks.

**How do you judge the outcome?** One business metric tied to time is average handle time (AHT), the mean time the chatbot needs to resolve an inquiry. It varies widely with the complexity of the issue, and the general aim is an AHT below that of your human agents. Read it alongside deflection rate, the percentage of inquiries the chatbot successfully handles with no human involved. A typical deflection target is 70–80 percent, depending on how complex the inquiries are.